For a custom content document, the answer to "where did this quote come from?" is a pair of block numbers. The Claude API C# SDK reports them as `StartBlockIndex` and `EndBlockIndex`, next to the quote in `CitedText`. All three are properties of `CitationContentBlockLocation`, which can be matched on a citation's `.Value` or picked with `TryPickCitationContentBlockLocation`.

```csharp
case CitationContentBlockLocation b:
    Console.WriteLine($"Blocks {b.StartBlockIndex} to {b.EndBlockIndex}: {b.CitedText}");
    break;
```